**Deciding whether a report is a bug or intended behavior**

A report shows up in a Slack feedback channel and nobody knows yet whether it describes a defect. The request that settles it has two branches: a draft pull request with a fix if it is a bug, and an explanation of what the code does if it is intended. Sent to `@Claude` in that channel with the GitHub repository named, it has Claude Tag investigate the code. The second branch matters because it guarantees a reply in the thread when there is nothing to fix.